**Troubleshooting: Claude Code cloud sessions, routines and skill sync (October 2026 releases)**

**A cloud session never woke up after a container restart.**
A restart can lose a pending `/loop` wakeup or a scheduled task. Claude Code 2.1.290 shipped a fix for this, and 2.1.293 (October 7, 2026) reverted it. After the revert, Claude was no longer told about the lost wakeup or task, and the session stayed asleep.

**Claude in Chrome cannot reach the browser from a cloud session.**
Read the message Claude shows. Version 2.1.293 rewrote it for people who belong to more than one organization: it states that the extension must be signed in to the same organization, and it explains how to change that. Compare the organization in the extension with the one the session uses.

**A skill edited on claude.ai took a long time to arrive.**
Version 2.1.293 slowed claude.ai skill syncing while no session is in use. The check for changes moved from every 10 minutes to about every 40 minutes. The longer interval was stated only for idle periods.

**A routine published an artifact and nobody approved it.**
This was intended. Claude Code 2.1.292 (October 6, 2026) let routine runs, both scheduled ones and those started with Run now, publish a new artifact that only you can see without asking for approval. An artifact that requests connectors or other access still triggers an approval request, so a prompt on such an artifact is also expected. Installs with telemetry disabled received the same behavior in 2.1.295 (October 8, 2026).